A freelance developer named Tomasz has a client who wants an application built on Claude and the client's own data. He has already chosen a data framework, and he wants worked examples that pair it with Anthropic's models before he writes any code of his own.

His framework is LlamaIndex, a data framework for LLM-based applications that benefit from context augmentation. The Claude Cookbooks repository on GitHub, anthropics/claude-cookbooks, has a folder for it at `third_party/LlamaIndex`, titled "LlamaIndex <> Claude Cookbooks". That folder provides six cookbooks for building LLM applications using Anthropic and LlamaIndex:

1. Basic RAG (retrieval-augmented generation)
2. Router query engine
3. Sub-question query engine
4. ReAct agent
5. Multi-document agents
6. Multi-modal

Tomasz can open the folder and pick the notebook closest to his client's project. The examples in the Claude Cookbooks require a Claude API key.